**Q: I'm a product manager and I don't write code. A colleague told me I could still put together my own Agent Skill in less than half an hour. True?**

Yes, that matches what Anthropic says. Skill creation is expanding beyond engineers to product managers, analysts and domain experts across disciplines, and according to Anthropic they can create and test their first Agent Skill in under 30 minutes using the skill-creator tool. The tool guides its user through the process interactively.

An Agent Skill is a folder of instructions, scripts and resources built around a SKILL.md file. Anthropic also said it was working to make skill creation even more accessible, with improved tooling and templates that let anyone capture and share expertise.